Greta, a records technician whose agency uses Claude for Government, runs a Claude Desktop release older than version 4. She wants Claude to work through a folder of meeting notes, and later to answer a question about an attached PDF.

In versions before version 4, a user who sees Chat and Cowork chooses one before typing. They appear either as tabs at the top of the sidebar, next to Code, or as a choice in the message box. Chat is for questions, web searches and attached files, so it fits the PDF. Cowork is for working in a folder, so it fits the meeting notes. If Cowork is a tab, her projects are on that tab. If she can't select Cowork, she doesn't have it on that computer.